An address goes in, and a description of the loaded tab comes out. In Claude's browser use toolset, the address is passed as `{"url": "https://example.com/docs"}`. Your application's answer includes a `browser_state` block with a `tabs` list, where an entry reads like this:

```json
{"tab_id": "tab-1", "title": "Documentation", "url": "https://example.com/docs", "active": true}
```

The member tool that takes this `url` input, and whose result reports the tab it loaded, is `navigate`.